Rotating a client secret and sending app notifications are two Zoom Marketplace App operations listed with no `:admin` scope in the granular OAuth scopes reference of the Zoom plugin for Claude (anthropics/knowledge-work-plugins). Each has only a plain scope. For notifications that scope is `marketplace:write:notifications`, and for rotating the secret it is `marketplace:update:client_secret`.